**Q: I run operations and care about two things, client onboarding checks and closing the books. What does anthropics/financial-services have for each?**

Both jobs have a Claude Managed Agent template in the financial-analysis vertical. `kyc-screener` (KYC stands for know your customer) parses onboarding documents, runs rules and flags gaps. Its leaf workers are doc-reader, rules-engine and escalator, with `Write` held only by escalator. `month-end-closer` handles accruals, roll-forwards and variance commentary through ledger-reader, rollforward and poster, and poster is the only one with `Write`. Their steering events, the messages that direct each session, are:

```
Screen onboarding packet <id>
Close <entity> for period <YYYY-MM>
```

The repository notes that its agents do not approve onboarding or post to a ledger.